To learn a Claude Tag agent's full subject, the identifier its token carries, an operator can wait for the agent's first request and then read the gateway's authorization log. One caution applies: only a subject beginning with the organization's own Subject prefix belongs in the config. The log holds a single JSON line per authorization decision, including the verified subject and never the token. This logging is built into the sample gateway `anthropics/claude-tag-wif-gateway-sample`.